Embedding-based RAG (Retrieval Augmented Generation), which retrieves information that was converted into vector representations, is not sufficient when a Claude support chatbot receives queries that need real-time information. Account balances and policy details are two examples. For such queries, give the chatbot tool use, which enhances its ability to respond accurately with real-time data.